**Delete file** is an endpoint in the chats part of Anthropic's Compliance API. It permanently deletes a specific file, which the path identifies by `claude_file_id`:

```http
DELETE /v1/compliance/apps/chats/files/{claude_file_id}
```

The operation is destructive and cannot be undone. Its path matches that of Get file metadata, which uses GET, so the HTTP method decides whether the file is described or deleted.